`ant beta:organization retrieve` is the `ant` CLI command that fetches information about the Anthropic organization itself. It belongs to the Claude Admin API, which manages the organization and does not send messages. Over REST, the same read is `GET /v1/organizations/me` on `https://api.anthropic.com`. In the Python SDK (releases from August 26, 2026 on) it is a method called directly on the organization accessor, with no sub-resource in between:

```python
org = client.beta.organization.retrieve()
```

The Go SDK spells this operation `Organization.Get(ctx)`.